Sending one question and printing a text reply, as the Claude Platform quickstart does, touches only part of what Claude offers. A developer planning a larger application may want to know whether the platform has tools, context management or structured outputs. It has all three, and more capabilities besides. The place to browse the whole range of Claude capabilities is called the Features overview.